Admins of Claude Enterprise make two judgment calls about managing spend. They choose a review frequency, and they decide whether some group requires an additional review of its own spend. Those two calls underpin the organization's spend-governance posture, the term for its overall stance on where defaults such as the default model are placed, how regularly spend gets examined, and what takes place before anyone changes a cap.